**Off by one? Does `insert_line: 5` put the text before line 5 or after it?**

*Writing the `insert` branch of my handler for the Claude API text editor tool.*

It goes after. With the `insert` command of `text_editor_20250728`, the handler receives `path`, `insert_line` and `insert_text`, and places `insert_text` after the line numbered `insert_line`. This input adds a line below line 5:

```json
{"command": "insert", "path": "src/main.py", "insert_line": 5, "insert_text": "import os\n"}
```

The value `0` means the beginning of the file, ahead of the first line, so the handler has to accept it. A new header comment arrives that way. As with every command of this tool, verify that `path` stays within your project root before you write anything.